A reporter who covers professional services is writing about which office workers have taken most readily to AI tools. He needs an attributable claim about where lawyers stand compared with other kinds of knowledge workers.

He can cite Anthropic's article "Claude for the legal industry." In it, Anthropic says that in the months after it released its first legal plugin, legal professionals became the most engaged Claude Cowork users of any knowledge-work function. A plugin here is a package of tasks that lawyers run often, and Claude Cowork is where such plugins are available for work spanning many documents. The reporter should present the statement as Anthropic's own, limit it to engagement with Claude Cowork, and tie it to the period after that first plugin. Anthropic said it was building on that engagement with 20+ new MCP connectors and 12 new plugins.